**Questions and answers: new defaults in Claude Code 2.1.326**

*What does the `/claude-api` skill build agents on?*
As of Claude Code 2.1.326, it builds them on Managed Agents by default. The exception is a user who wants to host the agent loop themselves.

*Which theme does first-run setup suggest?*
Setup preselects "Auto (match terminal)". Before this release, the preselected choice was Dark mode.

*Can prompt suggestions be switched off in VS Code?*
Yes. The VS Code extension gained a setting named `claudeCode.promptSuggestions`, which turns prompt suggestions off.

*Which model handles automatic compaction in plan mode?*
Compaction condenses a long conversation. When it happens automatically in plan mode, 2.1.326 uses the model that is answering the user, for example Opus when `opusplan` is selected. The changelog noted that this can cost more.

*What happens on a self-hosted runner that has no `gh`?*
Linux and macOS sessions without `gh` get a built-in `gh api` by default. The feature runs via Anthropic, and Anthropic adds the session's GitHub sign-in, if any exists. Passing `--use-anthropic-gh false` disables it.

*Which of these changes come with a stated alternative?*
The skill's Managed Agents default gives way when the user wants to host the loop, the built-in `gh api` has its off switch, and prompt suggestions have their new setting. The theme change concerns the option preselected during first-run setup.